**Clearing stale tool results without losing Claude's earlier reasoning**

Long agent conversations collect tool results that are no longer needed. Cutting them out on the client counts as a history edit and fails the Claude API's prefix check, the preserved thinking test that everything before a replayed `thinking` block is unchanged. The safe route is to keep sending the results as they were and let the server do the clearing. That feature is server-side context editing: use `clear_tool_uses_20250919` together with the beta `context-management-2025-06-27`.